**`batches.cancel(&batch.id).await?` in one line**

`batches.cancel(&batch.id).await?` is the Anthropic Rust SDK call for canceling a batch in the Claude Message Batches API. Its argument is a reference to the ID of the batch to cancel. The `batches` value comes from `client.messages().batches()`, the handle that also provides `create`, `retrieve` and `results`.

```rust
let batches = client.messages().batches();
let batch = batches.create(requests).await?;
batches.cancel(&batch.id).await?;
```